**Q: Reusing a code execution container plus Skills in one Claude API request: string or object?**

Object. In a manual loop, once a response has a `container`, its last `container.id` goes back as the `container` parameter on every later request. When the request also uses Skills, the ID and the skills list travel together in that one parameter. In Python:

```python
container={"id": last_container_id, "skills": [...]}
```

Here `last_container_id` is the most recent `container.id` you received, and the list holds your Skills entries. Keep using that ID even if a later response has no `container`. If the ID is omitted, a turn resumed after `pause_turn` starts in a new container and earlier files are gone.